A front-end developer at a garden-supply retailer has two questions before wiring up a chat window: what will arrive while the assistant answers, and how does it come to remember what a customer said?

In the Messages API runtime of Claude Commerce Agents (the anthropics/commerce-agents repository), `stream_turn` emits five kinds of event: `text_delta`, `tool_call`, `ui`, `cart_update` and `turn_complete`. On the merchant side, `change_update` takes the place of `cart_update`. Memory extraction is a separate call that the host makes after the turn has streamed:

```python
async for event in agent.stream_turn(messages, session, state):
    ...   # text_delta, tool_call, ui, cart_update, turn_complete
await agent.update_memory(messages, session)
```

That last call exists on the Messages API path only. If the retailer later runs the agent on the Agent SDK or on Managed Agents, this memory extraction step is not part of those paths.